**Q: I'd like one more workspace on my telemetry destination's list. Which Claude API call does that?**

Use the beta organization endpoint Add a Telemetry Destination Workspace. A telemetry destination is a place where workspaces' spans get sent, and it can carry a workspace list that controls which workspaces it covers. This endpoint puts a single workspace on that list:

```
POST /v1/organizations/telemetry_destinations/{destination_id}/workspaces/{workspace_id}
```

Both IDs go in the URL path. Each call handles exactly one workspace, so adding three workspaces means three requests. Check the list type first, because adding under `include` starts the workspace's spans flowing to the destination, while adding under `exclude` stops them. A destination whose `workspaces.type` is `all` has no list, and the call returns 400.